# Design note: drill-down views for an internal usage dashboard

The dashboard reads from the Claude API's Get Token Usage By Dimension endpoint, `GET /v1/organizations/analytics/usage`. The endpoint is in beta, takes an API key with the `read:analytics` scope or an Admin API key, and is unavailable to organizations with HIPAA readiness enabled, whose requests return 400.

**Entity views.** Each overview uses a `group_by[]` dimension, and clicking a row applies the matching filter. A selection is capped at 100 items per filter.

| Entity | Overview dimension | Filter | ID form |
|---|---|---|---|
| Claude Managed Agents session | `session_id` | `session_ids[]` | `sesn_...` |
| User profile | `user_profile_id` | `user_profile_ids[]` | `uprof_...` |
| Workspace | `workspace_id` | `workspace_ids[]` | `wrkspc_...` |
| Originating Slack channel | `slack_channel_id` | `slack_channel_ids[]` | |

**Service tier control.** The picker offers the six values that `service_tiers[]` accepts: `standard`, `batch`, `priority`, `priority_on_demand`, `flex` and `flex_discount`. The comparison view sends `group_by[]=service_tier` to get values for each tier.

**RBAC group view.** The `rbac_group_ids[]` filter takes up to 100 entries, and either a bare group UUID or a tagged `rbac_group_...` ID is valid. Two behaviors need a label in the interface. Membership is evaluated on the UTC day of the usage, so a person who joined a listed group partway through the range matches only on days of membership. Usage that carries no group attribution never matches, so this view can show less than the unfiltered report.

**Paging.** The endpoint pages by cursor. The dashboard stores the `next_page` field of each response and sends it as the optional `page` parameter to load more rows. Because the cursor is opaque, the dashboard neither interprets it nor constructs one itself.